An event coordinator has spent the afternoon in a long chat thread with caterers' quotes and colleagues' comments, and she wants a summary without copying everything into another window and explaining the background again.

Claude Tag is meant for this. Anthropic's product puts Claude inside chat tools like Slack. She tags @Claude in the thread, just as she would tag a coworker, and writes what she needs. Claude picks up the context of the conversation, completes the task, and posts the answer or results back in that same thread. Because it works from the discussion it was tagged in, she doesn't have to restate it, and the result lands where the conversation already is. Anthropic described Claude Tag this way in its article "How Anthropic employees use Claude Tag," dated August 28, 2026.